In Step 6, the payroll-prep skill of Anthropic's small-business plugin has Claude walk the owner through anomaly flags one at a time. For each flag Claude covers what was found, what it would mean if left as is, and what the owner wants done. It then records the answer and applies it. The skill forbids batching the flags into a single "looks good?" question.